**For container images and dependency manifests, do I need to build my own vulnerability prioritization?**

Anthropic's post "Preparing your security program for AI-accelerated offense" points to existing tooling. It notes that, for container images and dependency manifests, several open-source scanners run as a single continuous integration step and annotate the CVEs (Common Vulnerabilities and Exposures) they report with data from two places. One is the CISA Known Exploited Vulnerabilities (KEV) catalog, which lists vulnerabilities confirmed to be under active exploitation. The other is the Exploit Prediction Scoring System (EPSS), a daily-updated probability that a CVE will be exploited in the next 30 days. With those annotations, Anthropic says, prioritization is built in.